A user who wants Claude to work from meeting summaries, transcripts, and visual notes can give it that access by connecting Claude to a Meeting.ai account. The connector that makes this link appears in the Claude marketplace under the name Meeting.ai, and its stated purpose is to let people record, read, and share their meeting notes with Claude.